# Worked example: three ids that a Java application carries between Claude API calls

An application built on the Claude API Java SDK runs a multi-turn assistant with user profiles, cache diagnostics and programmatic tool calling. All three features are non-beta. Each one returns an id that a later request has to include.

**Before the conversation: the profile id.** The application creates a profile with `client.userProfiles().create(...)`. An existing profile is fetched with `.retrieve(id)`, and `.list()` enumerates them. The returned id goes on the `MessageCreateParams` builder:

```java
.userProfileId(id)
```

**Turn one: nothing to point back to.** Cache diagnostics refer to a previous message, and the opening turn has none, so the value is null. Java finds a bare `null` ambiguous here, which is why it is cast to `String`:

```java
.diagnostics(DiagnosticsParam.builder().previousMessageId((String) null).build())
```

The application marks the block it wants cached with `CacheControlEphemeral`. For programmatic tool calling, where code execution may call the application's own tool, it uses `CodeExecutionTool20260120`, `Tool` and `ContentBlockParam`, and allows the caller on the tool's builder:

```java
.addAllowedCaller(Tool.AllowedCaller.CODE_EXECUTION_20260120)
```

**Turn two: the message id and the container id.** The first response now supplies two values. With that response stored as `previous`, the diagnostics parameter becomes:

```java
.diagnostics(DiagnosticsParam.builder().previousMessageId(previous.id()).build())
```

The container id is read from the same object and set on the new request:

```java
.container(previous.container().get().id())
```

Both turns are sent with `client.messages()` and the `MessageCreateParams` from `com.anthropic.models.messages`.